# Decision guide: synchronous call, Batch API or a different Claude model?

A team over its Claude API budget often looks at the model first, because it is the easiest thing to change. It is better left for last. The model sets the product's intelligence ceiling, while prompt caching, batching, input and output token management, and agent-loop efficiency are free wins that leave the model in place. Take those first.

Batching is one of those wins, and whether it applies depends on timing. The Batch API processes a submitted set of requests asynchronously within 24 hours and bills their tokens at half price. Prompt caching still applies inside a batch, so the two discounts stack.

| Workload | Path |
|---|---|
| Nightly eval run | Batch API |
| Data exploration | Batch API |
| A response that a user is waiting for | Synchronous |
| Output needed by a fixed deadline | Synchronous |

**Is anyone waiting on the answer?** If so, stay synchronous. Most batches complete with plenty of the window to spare, yet the 24 hours are an expiry and not an SLA, so they give a deadline nothing to rely on.

**How much does batching save?** The Claude Cookbook's cost optimization guide (August 9, 2026) sent the same ten claim-triage requests both ways. The synchronous total was $0.7379 and the batch total was $0.3653, with the same input token counts on each side, a saving of 50%.

**Is the budget still out of reach?** Once caching, batching, token management and loop efficiency have been applied, model selection and the `effort` setting are the remaining levers, and an eval should confirm that quality holds as they change.